One laptop shell does everything for the solo developer of a chess-coaching agent: her profile exports an API key for personal scripts, and the same window runs Docker Compose for self-hosted Claude Managed Agents. Her stack also has an extra egress file and a custom project name.

That terminal needs three adjustments before any Compose command. Compose hands the values of certain variables to the server, which then uses them for model calls, so she clears them:

```bash
unset ANTHROPIC_BASE_URL ANTHROPIC_API_KEY ANTHROPIC_AUTH_TOKEN
```

Because the stack uses an extra Compose file, `COMPOSE_FILE` must list every file, including `docker-compose.yml` and any `docker-compose.override.yml`:

```bash
export COMPOSE_FILE=docker-compose.yml:docker-compose.egress.yml
```

Last, she exports her custom project name as `COMPOSE_PROJECT_NAME`. A stack without extra files or a custom name needs only the `unset` line.